An install's **certificate authority (CA)** on a Claude Enterprise MCP tunnel can't be revoked without an immediate effect. Every install that still uses the revoked CA starts failing requests right away, and the failures continue until an Owner adds the CA again or you replace it. This is why the cleanup after a wrong tunnel domain or ID limits CA revocation to the wrong tunnel, meaning the other tunnel that became involved by mistake. The cleanup never revokes a CA on the correct tunnel.